**How do I stop the optimizer in my Claude cost search from explaining every result after the fact?**

Make it predict before it measures. Each round's proposal should commit to the following, for every cell (configuration) it plans to test:

- a point estimate and an 80% interval for score
- a point estimate and an 80% interval for cost

The proposal also needs named falsifiers, statements of the form "if X happens, the lever is dead; say so". A lever is the axis being changed that round.

Once the round has run, compare each outcome with its interval. Where results fell outside, shift the next round's intervals toward what was observed and widen them. The predictions and falsifiers are on record before the data arrives, so a miss is visible as a miss.